**Q: I'm writing a Claude Code plugin and want each project to keep its own options. Does Anthropic's plugin-dev toolkit suggest a place to put them?**

Yes. The plugin-dev toolkit, Anthropic's set of seven skills for building Claude Code plugins, includes one called plugin-settings for this job. It teaches a configuration pattern built on a file at `.claude/plugin-name.local.md`. That file has two parts: YAML frontmatter followed by a markdown body. The skill names three situations where it applies: making a plugin configurable, storing per-project state, and implementing user preferences. Your case, with options that differ from one project to the next, falls under per-project state.